To limit where Claude can go on the web, a Claude API developer puts a domain list on the definition of a web-accessing server tool. The list either names the permitted domains or names the forbidden ones, and the two styles cannot be combined in the same request. Forbidden domains go in `blocked_domains`, while permitted domains go in `allowed_domains`, as in this search tool limited to two entries:

```json
{"type": "web_search_20250305", "name": "web_search", "allowed_domains": ["example.com", "docs.python.org"]}
```